A platform lead named Devraj wants two things from Claude Code on his team's repository: code gets formatted after each edit, and one risky command is never run. He wrote both rules into the instructions that set Claude's tone and response format for the session, and he now wonders whether he can rely on them without exception.

He can't. Those instructions are an output style, and an output style only gives Claude instructions to follow. It doesn't guarantee that something always happens or never happens.

Claude Code's feature for things that have to happen every time is the hook. Formatting after each edit and blocking a command are both hook jobs, so Devraj should move his two rules there. The output style remains the right place for role, tone, and format preferences, such as shorter replies or explanations beside the code.